Suppose a clinic's office staff mistyped the doctor's identifier on a request form, and the insurer's reviewer runs the case anyway. He needs to be told that the check failed and what that failure means for the outcome.

The prior-auth-review-skill in Anthropic's anthropics/healthcare repository has a rule for this. When an MCP connector or WebFetch lookup has an issue, Claude explains what went wrong and what happens next. The skill's example concerns the NPI, the identifier used to verify a provider:

```
NPI verification failed - Provider NPI not found in database. This will result in automatic DENY per policy.
```

The message pairs the cause with its consequence. The skill's decision policy is set in `references/rubric.md`, which an organization can edit, and its README states that AI-generated recommendations require human review before becoming final.